**Onboarding notes: how should I describe the two project styles?**

*I'm writing a glossary for engineers who will use the Compliance API with our Claude Enterprise organization. "Classic project" and "new projects experience" both appear. What's a one-line definition of each?*

Define a classic project as a bundle of related chats. Define a project in the new projects experience as a single ongoing conversation: Claude coordinates the related work inside that conversation and starts a thread for each task. The distinction shows up in the data your engineers will see, because the newer kind holds remote sessions where the classic kind holds chats. Add one more glossary line for `is_coordinated`, the field on a project that is `true` for the new projects experience and `false` for a classic project.